Three complaints land on a support engineer's desk about a ticket-handling agent: it sometimes misreads the request, it fails on the same refund step again and again, and once it errs it cannot recover. Anthropic's article on the Claude Agent SDK pairs each symptom with a remedy to consider, phrased as questions. An agent that misunderstands the task might be missing key information, so can the structure of the search APIs be altered to make what it needs easier to find? When it fails at a task repeatedly, can a formal rule be added in the tool calls to identify and fix the failure? If it can't fix its errors, can it be given more useful or creative tools to approach the problem differently? The engineer can match each complaint to one of these three questions.